Most readers of a gardening-advice newsletter live around Sydney, and its builder wants the Claude requests behind it routed through Australia. So far he has only pointed his client at an Australian AWS region, while the model ID still begins with `global.`.

That prefix still selects the global endpoint, which routes dynamically. On Amazon Bedrock's `bedrock-runtime` endpoint, a regional endpoint (CRIS), which routes traffic through one geography, takes two steps. First, swap `global.` for a regional prefix that the chosen Claude model takes: `au.` for Australia or `us.` for the US. Check that the model offers the prefix, because the endpoint types on offer vary by model. Second, send the request to an AWS region inside that geography: `ap-southeast-2` pairs with `au.`, and `us-west-2` pairs with `us.`. On Claude 4.5 and later models outside AWS GovCloud, regional endpoints cost 10 percent more than global ones.